No email arrives when Anthropic finishes reviewing a connector for the **Continue with Claude** dialog box (beta), so the outcome has to be checked in the Claude Console. A rejection shows as **Not approved**: Anthropic support can explain why, and resubmitting is allowed. **Live** signals that users get the dialog box within about 2 hours. An ongoing review reads **In review**, while **Test link only** indicates the dialog box is confined to the test page. These values appear on the connector's row, in the **Sign-up with Claude** column.